Zoom RTMS (Realtime Media Streams) processing is event-triggered. The developer's backend waits for an RTMS start webhook event, and only after it arrives does stream handling begin. For a Zoom meeting, the start event is `meeting.rtms_started`. The `zoom-rtms` skill in the partner-built Zoom plugin for Claude lists this behavior among the critical points to read first.